A student named Rafael is building his first client for a remote tool server. Since that server is the one that refused him, he sends it his request for an access token and gets nowhere.

He is asking the wrong party. In the example authorization flow of the Model Context Protocol (MCP) specification, version 2026-07-28, the MCP server acts as the resource server, and tokens come from the authorization server. Timing matters as well. The MCP client first retrieves the authorization server metadata, the document from which it learns that server's endpoints and capabilities. After that, the OAuth 2.1 authorization flow takes place between the client and the authorization server. The client then sends its token request to the authorization server and receives an access token in reply. Rafael should redirect his token request there and place it after metadata retrieval and the OAuth 2.1 flow.